The Verification Portal, Anthropic's site for applying to programs, offers separate terms after your Enterprise Frontier Safeguards (beta) application is approved and an organization is set to **Customer use**. Accepting them lets a product for people outside your company use supported Covered Models, the models that require data retention, under Legacy zero data retention. If the product is a promptable offering, where outside users prompt the model and get open-ended responses, give that access only to eligible customers. A company with no promptable offering can instead ask its account team or Anthropic support for the same access without the terms.